**Design note: three Claude apps gateway additions in Claude Code 2.1.284**

An organization that runs the Claude apps gateway has to plan how the gateway authenticates to its identity provider, where telemetry goes and what users see about spending. Claude Code 2.1.284, released September 28, 2026, added an option in each area.

**Identity provider authentication.** Some identity providers issue certificate credentials instead of client secrets. For those, the release added certificate client authentication, named `private_key_jwt`, between the gateway and its identity provider.

**Telemetry export.** The gateway forwards telemetry to the destinations in `telemetry.forward_to`. A destination gained this auth option:

```
auth: { google: {} }
```

With it, telemetry could be exported straight to Google Cloud's OTLP endpoint, using the Google Cloud credentials that the gateway itself holds.

**Spend visibility.** The gateway's spend limit began appearing in dollars in `/usage` and in the status line, as in "$271.40 / $500.00 spent this month". The condition sits on the gateway side: the amounts appear when the gateway runs 2.1.284 or later, so a rollout plan should include updating the gateway. For anyone who builds on status line data, the `rate_limits.spend_limit` object gained three fields:

- `used_usd`
- `limit_usd`
- `period`

The first two options serve different connections and are not interchangeable. `private_key_jwt` concerns the link between the gateway and the identity provider, while `auth: { google: {} }` belongs on a telemetry destination.